Asked to write a one-page checklist for how her department should compare accounts at month end, an assistant controller at a university wants to be sure she covers every area. The reconciliation skill in Anthropic's finance plugin lists eight best practices that can serve as her headings: timeliness, completeness, documentation, segregation, follow-through, root cause analysis, standardization and retention. In brief, they cover finishing within the close deadline, reconciling every balance sheet account on a set frequency, recording who prepared and reviewed the work, keeping the reconciler separate from the transaction processor, tracking open items until resolved, fixing causes of recurring items, using consistent templates, and keeping records under the retention policy. The skill does not give financial advice, so qualified financial professionals should review reconciliations before sign-off.